Migrating a museum's decades-old collection catalog into a new schema is a job that spans several days. The developer's agent, built on Claude Opus 4.8, works toward that goal unattended, and he wants more confidence that the naming rules he sets on Monday are still followed on Wednesday.

Claude Fable 5 suits this kind of run. One of its improvements over Claude Opus 4.8 is long-horizon autonomy, the ability to keep producing useful work over an extended period. Claude Fable 5 completes multiday, goal-directed runs and shows strong instruction retention across long, complex tasks, which is the property that the catalog rules depend on.

The developer gives Claude Fable 5 the goal and the rules at the start. Because autonomous runs last so long, he should consider checking on progress asynchronously, for example through a scheduled job, instead of blocking until the work ends.